When Claude declined to open a restricted forecast in SharePoint, a sales analyst downloaded it and attached it to a chat. Claude read it. His administrator wants to know whether the setup is broken.

It isn't. Sensitivity label blocking, in beta for Claude Enterprise plans, blocks chosen Microsoft Purview labels in the Microsoft 365 connector and in Claude for Excel, PowerPoint, Word, and Outlook. It doesn't check files given to Claude directly, outside the connector: files attached in chat, projects, or Cowork, and local files in Cowork.

Pasted, typed, or quoted text isn't checked either. That includes text copied from a blocked document, and an unlabeled reply, forward, or draft that quotes a blocked email. The analyst can still open the forecast in Microsoft 365, so the administrator can't expect the label list to stop uploads or copying.